**List, Update and Enable API Key endpoints**

List API Keys, Update API Key and Enable API Key are three endpoints in the Claude API's beta Organization API. List API Keys uses `GET`, while the other two use `POST` with the key's ID in the path. Enable API Key turns a disabled API key back on.

```
List API Keys:   GET  /v1/organizations/api_keys
Update API Key:  POST /v1/organizations/api_keys/{api_key_id}
Enable API Key:  POST /v1/organizations/api_keys/{api_key_id}/enable
```